**We got `external_key.failed`, but my test call to the Messages API went through fine. False alarm?**

Not necessarily. Claude Messages API requests can keep succeeding for up to 1 hour after a customer-managed encryption key stops working. A successful request therefore means either that the key works or that it broke less than an hour ago. To tell these apart, send the request again an hour after the `external_key.failed` event, which comes from organization webhooks (beta).

There's a lag in the other direction too. Once you've fixed the key, an error can persist for a few minutes, so a failure right after the fix doesn't prove that the fix was wrong.